**Q: I'm new to the claude-for-legal plugins and want to try the patent freedom-to-operate check. What do I actually type, and do I need to have everything written up first?**

In the ip-legal plugin from Anthropic's claude-for-legal repository, the freedom-to-operate triage skill is invoked as `/ip-legal:fto-triage`. You can follow the command with a description of the product, process or feature and the jurisdictions. The skill's own example is:

```
/ip-legal:fto-triage "an on-device speech recognition model for consumer wearables, US launch first"
```

A full write-up isn't required. You can give just the subject, or run the command with no argument at all, and the skill asks for the details:

```
/ip-legal:fto-triage
```

Either way, the output is a first look at potentially blocking patents and not a freedom-to-operate opinion.